**Two checks before pausing on Claude's behalf**

Before an application using async tools on the Claude Messages API pauses, it should ask whether anything is running. If nothing is, there is no result to wait for. It should then ask whether the response holds a second call, including a server tool call or MCP connector call that has no result. All of a response's calls get answered in a single message, so pausing would keep that other tool's first result back. With nothing running or with a second call present, answer `wait` instead of holding it.